**Keeping an estate meeting from retreading old ground**

So that a client meeting doesn't go back over topics already covered, one skill in Anthropic's Claude for Financial Advisors plugin leads its brief with recent history. It reads the CRM, which may be Wealthbox, Redtail or Salesforce, for the items discussed and actioned since the previous meeting, and places them at the top. This is how the estate-and-tax-brief skill begins the estate and tax brief that it prepares for a household.